From the model's point of view, an internal Model Context Protocol (MCP) tool wrapped as a custom tool in Claude Managed Agents (beta) needs no special calling convention. The extra hop happens in your self-hosted sandbox, where the worker passes permitted calls to the MCP server on your network, using the session it already holds open, and then reports the server's reply. The two events that bracket this hop are `agent.custom_tool_use`, emitted by the agent to request the call, and `user.custom_tool_result`, posted by the worker with the response.